**Our gateway won't take the signed assertion directly. It has to be swapped for an OAuth token. What does self-hosted Claude Managed Agents need for that?**

Add the `inference.credentials.exchange` group, which applies with `inference.provider: gateway` and `inference.credentials.supplier: oauth_exchange`. Two of its settings are required for an exchange. `token_url` is the OAuth token endpoint where the server trades the assertion for a token. `grant_type` is the `grant_type` value that the server sends, such as `urn:ietf:params:oauth:grant-type:jwt-bearer`.

```yaml
inference:
  credentials:
    supplier: oauth_exchange
    exchange:
      token_url: "https://idp.example.com/token"
      grant_type: "urn:ietf:params:oauth:grant-type:jwt-bearer"
```

The URL is a placeholder. Neither setting has a default. You still configure the `assertion` settings, since the callback they describe supplies the assertion.